**Q: Our agents run on a self-hosted sandbox, and we depend on session webhooks and scheduled deployments. A colleague said async tools rule out half of Claude Managed Agents. True?**

Your colleague is mistaken. In Claude Managed Agents (beta, header `managed-agents-2026-04-01`), a session with async tools supports self-hosted sandboxes, session webhooks and scheduled deployments. It also supports permission policies, session budgets, subagents and advisors, workflow runs, defined outcomes, MCP servers, web fetch and OpenTelemetry spans.

Most of these features carry extra rules in such sessions, and two affect your setup directly. Update your self-hosted sandbox worker first, before you use async tools with it. Also expect that a call might get no webhook, so don't treat session webhooks as a complete record of calls.